**Replacing an earlier credential with a `wag` credential**

A `wag` credential, used for workload authorization grants (beta) in self-hosted Claude Managed Agents, can take over from another vault credential. In that case the earlier one needs cleanup. Once nothing uses the earlier secret, revoke it at the place where it was issued, and delete its credential. Choose deletion over archiving, because archiving can leave a secret stored.